Nonstandard schema keywords, meaning keywords outside the JSON Schema standard, are mostly rejected by Claude Sonnet 5.6. When a Claude API request uses structured outputs or strict tool use and its schema includes such a keyword, the usual response is a 400 error. `nullable` is one example. Acceptance by Claude Sonnet 5.5 is no guarantee for the newer model, so these keywords need to be removed or replaced as part of the migration.